# Code Review: A Handler That Misreads Cross-Thread Messages

This Python handler was written for a Claude Managed Agents multiagent session (beta, `managed-agents-2026-04-01`), where a coordinator delegates to subagents and each agent has its own thread with its own event stream. The author calls it for events from the primary stream, which belongs to the coordinator, and also for events from child streams.

```python
def handle(event_type, payload):
    if event_type == "agent.thread_message_received":
        print("subagent finished:", payload["from_agent_name"])
```

**Finding.** The label is wrong on child streams. The direction of a message event is relative to the thread whose stream carries it, and the coordinator has no special standing. A single delegated task shows up as `agent.thread_message_sent` on the primary stream and as `agent.thread_message_received` on the child's. On a child stream, this code announces completion at the moment the task arrives.

**Second finding.** Even on the primary stream, "finished" claims too much. There, `agent.thread_message_received` means an agent sent the coordinator a report or a question.

**Suggested rewrite.** Describe each message from the viewpoint of the stream being read:

```python
def handle(stream_owner, event_type, payload):
    if event_type == "agent.thread_message_received":
        print(payload["from_agent_name"], "->", stream_owner, payload["content"])
    elif event_type == "agent.thread_message_sent":
        print(stream_owner, "->", payload["to_agent_name"], payload["content"])
```

The payload fields follow the direction. A sent event means this thread messaged another one, and it carries `to_session_thread_id`, `to_agent_name` and `content`; on the primary stream it is the coordinator handing out a task or a follow-up. A received event means something arrived on this thread, and it carries `from_session_thread_id`, `from_agent_name` and `content`.